A real-estate due-diligence agent pulls zoning records, flood maps and tax histories for one property after another. By the twelfth property, the team notices that findings from early addresses creep into answers about later ones, although the request still fits the context window.

Context editing, a beta feature of the Claude API, selectively clears specific content from conversation history as that history grows. Lower cost and staying within limits are only part of its purpose. It also curates what Claude receives: context is a finite resource with diminishing returns, and irrelevant content degrades model focus.

For stale tool output, the team adds tool result clearing and the required beta header. In Python:

```python
response = client.beta.messages.create(
    model="claude-opus-5-6",
    max_tokens=4096,
    messages=[{"role": "user", "content": "Look up the zoning rules for the next property"}],
    tools=[{"type": "web_search_20250305", "name": "web_search"}],
    betas=["context-management-2025-06-27"],
    context_management={"edits": [{"type": "clear_tool_uses_20250919"}]},
)
```

For most long-running conversations, server-side compaction remains the primary way to manage context.